A CTO at a publishing company reads about a six-step method for porting code with AI agents and plans to hand it to her team as a fixed checklist. The method's own authors advise against that. Anthropic's July 16, 2026 guide, "How Anthropic runs large-scale code migrations with Claude Code," opens its best practices with "Don't follow this guide blindly." The reason given is that each migration is different. Even the guide's two examples diverged: Jarred Sumner kept the compiler out of the translation loop because cargo takes minutes, while Mike Krieger ran the TypeScript compiler inside every loop because it checks a unit in seconds. Anthropic advises treating the guide as a starting point and planning the specific migration with Claude before committing to it.